A farm-equipment marketplace is moving its listing assistant to Claude Models on Google Cloud (Anthropic managed). The engineer's first idea is to keep his existing `ant` CLI scripts, swap the address in `--base-url`, and paste a new value into `--workspace-id`.

Those two flags are the wrong ones for this setup. For Claude Models on Google Cloud (Anthropic managed), `ant` has a dedicated family of global flags, all starting with `--google-cloud-`, and they are used instead of `--workspace-id` and `--base-url`. There are four:

- `--google-cloud-project`
- `--google-cloud-workspace-id`
- `--google-cloud-location`
- `--google-cloud-base-url`

So the migration means removing `--workspace-id` and `--base-url` from the scripts and expressing the project, workspace, location and base URL settings through these `--google-cloud-*` flags.